Baseline and validation runs in a Claude API cost project are billable. The baseline records the starting point, each lever's validation pass checks one change, and all of them exercise the model and spend real API money. Approval comes before the spending, in one of two forms: explicit sign-off ahead of each run with its expected cost stated, or a single measurement budget, approved once, that covers the whole set of runs.